Before each new request, a wedding seating planner sorts the content blocks of every saved Claude reply by type, so the history is easier to read. The Claude API rejects the sixth turn:

```text
messages.{i}.content.{j}: `thinking` or `redacted_thinking` blocks in the latest assistant message cannot be modified. These blocks must remain as they were in the original response.
```

The developer inspects the newest reply and finds nothing wrong. The word `latest` misleads here, since the changed block can be in any assistant turn. This 400 `invalid_request_error` means that a thinking block, which holds Claude's reasoning, was edited, reordered, or dropped from a run of blocks. The sort had reordered blocks in an earlier turn.

The planner has to send each assistant turn back exactly as it came, with its `redacted_thinking` blocks included. The sorting step comes out of the code that builds requests.